Mei maintains a plugin that drafts lesson plans for teachers. Her latest version broke one of the rules in Anthropic's directory, and the developer portal listed which one. She fixed it in minutes and doesn't want to wait around for the directory to notice.

She first looks at the plugin's **Review** tab at claude.ai/directory/manage. It shows no **Resubmit for review** button, which appears only on rejected submissions, so hers wasn't rejected. In that case she pushes the fix to the tracked branch, the branch where the directory looks for new versions of her plugin, and then selects **Check for new commits** on the plugin's page.

Skipping that last step doesn't lose the fix. The directory finds the new commit at its next scheduled check instead of right away.